Parity between the iOS Zoom Meeting SDK and its wrappers or samples should not be taken for granted; the current API surface needs confirming first. The "Meeting SDK (iOS) Pointers" page of the partner-built Zoom plugin, in the anthropics/knowledge-work-plugins repository, directs that check to the iOS reference map, linked from the page as `../ios/references/ios-reference-map.md`.